Organizations, databases, branches, schema and Insights data are the five areas that Claude can reach once a user adds the PlanetScale connector from the Claude marketplace. Each area appears in the connector's tool names. For example, `planetscale_get_organization` covers an organization, `planetscale_get_database` a database, `planetscale_get_branch` a branch, `planetscale_get_branch_schema` a branch's schema, and `planetscale_get_insights` the PlanetScale Insights data. All five areas belong to the user's own PlanetScale account.